# Decision guide: two clocks and three IDs in a Managed Agents webhook

Several values in a Claude Managed Agents webhook delivery look interchangeable and are not. Start from the question your code is asking.

**"Which event is this?"** Read the top-level `id` in the JSON body, a string such as `whe_9d5c1f7e...`. The `webhook-id` request header holds the identical value, so there is no need to reconcile the two. When the Python SDK's `client.beta.webhooks.unwrap()` has verified and parsed the request, the value is available as `event.id`.

**"Which session do I fetch?"** Use `data.session_id`, which looks like `session_01XYZ...`. A `whe_` prefix on a value you are about to pass to `client.beta.sessions.retrieve()` is a sign that you picked up the event's ID where the session's ID belongs.

**"Can I use `data.id` for that?"** Avoid it. A session payload can show the same `session_01XYZ...` string there, but `data.id` is deprecated. Choose the field named after the resource: `data.session_id` for a session event, or `data.vault_credential_id` for `vault_credential.refresh_failed`.

**"When did the state change happen?"** Take `created_at` from the body, for example `"2026-03-18T14:05:22Z"`. It marks the occurrence of the event and says nothing about when Anthropic tried to send it. An activity feed that tells a user when an agent went idle should show this value.

**"When was this request attempted?"** Look at the `webhook-timestamp` header, which is the clock for the delivery attempt.

| Need | Value |
|---|---|
| Event identity | top-level `id` or `webhook-id` header |
| Session to retrieve | `data.session_id` |
| Time of the event | `created_at` |
| Time of the attempt | `webhook-timestamp` header |